On day one of a hackathon project, a developer at a bookstore chain copies a fresh key into his activity-report prototype and sends a request to Claude Platform's Compliance API. He gets a 400 and assumes that he mangled the key while pasting, so he copies it twice more.

The key is valid. An unrecognized key would have produced a 401. His response has type `invalid_request_error` and this message:

```text
Compliance API is not enabled for this organization
```

It means the Compliance API has not been enabled for the organization, or the parent organization, that the key belongs to. Until it is, every endpoint answers this way, apart from certain endpoints for a linked Claude Console organization with Enterprise Frontier Safeguards. The remedy lies outside his code: have the Compliance API enabled, then resend the request.